**Pause length between retries, Anthropic Rust SDK?**

*Fixed delay or something smarter? I see uneven gaps in my logs.*

The delay isn't fixed. Before trying a failed Claude API request again, the SDK looks at the response. If it has a `retry-after` header, the SDK waits for as long as that header says. Without one, it falls back to a short exponential backoff, meaning that the pause grows from one attempt to the next.

That explains uneven gaps: some waits come from the server's header and others from the backoff. By default you'll see at most two such pauses per request, since the SDK retries up to two times, and `max_retries()` changes that count. The Rust SDK is in beta, so minor releases before 1.0 can include breaking changes.